# Troubleshooting: A First Streaming Program with the Anthropic Go SDK

Match the symptom to a check when a Go program that streams from the Claude API misbehaves.

**The imports do not resolve.** Compare them with the real paths. The module is `github.com/anthropics/anthropic-sdk-go/v2`, used in code as `anthropic`, and `option.WithAPIKey` comes from `github.com/anthropics/anthropic-sdk-go/v2/option`. Install with `go get github.com/anthropics/anthropic-sdk-go/v2`, including the final `/v2`.

**The streaming call is assigned to two variables.** That shape belongs to `client.Messages.New`, which returns a message and an error. `client.Messages.NewStreaming` returns the stream alone. Both calls take a context first and an `anthropic.MessageNewParams` value second.

**The program exits with no text and no complaint.** Look for a missing `stream.Err()` test after the loop, since that method is how a stream's error is read.

**Authentication is in doubt.** Without `option.WithAPIKey("my-anthropic-api-key")` in `anthropic.NewClient`, the key defaults to the `ANTHROPIC_API_KEY` environment variable, so confirm that it is set for the process. A personal or service account key scoped to the organization has a further requirement: send the workspace ID in the `anthropic-workspace-id` request header.

**Text printed, but the final message is empty.** Printing fragments does not fill the message. Call `Accumulate` on every event and check what it returns:

```go
stream := client.Messages.NewStreaming(ctx, params)

message := anthropic.Message{}
for stream.Next() {
	event := stream.Current()
	if err := message.Accumulate(event); err != nil {
		panic(err)
	}
	if e, ok := event.AsAny().(anthropic.ContentBlockDeltaEvent); ok {
		if d, ok := e.Delta.AsAny().(anthropic.TextDelta); ok {
			print(d.Text)
		}
	}
}
if stream.Err() != nil {
	panic(stream.Err())
}
```

**The call needs to be stoppable.** Cancellation in this SDK works through contexts, so pass a cancellable one as `ctx`.